A mobile developer reports that her builds are stuck, while a backend colleague says his are fine. The person on call has to work out how wide the problem is.

This is the first check in the example runner-infra triage reference, a fictional worked example in Anthropic's oncall-kit: scope by runner class, meaning the groups of CI build machines. The scope narrows the suspects. A problem in one class points at that class's image, instance type or pool config. A problem across all classes points at the scheduler or the cloud provider. The sample query is:

```
(query: {{metrics}} → runner.queue_age by class, runner.available by class)
```

`{{metrics}}` names a capability, the metrics source, since the kit's skills name no vendor and the generated `STACK.md` maps each capability to the team's connected tool. Both metrics are broken out by class.